**Q: Experienced backend dev here. We want Claude inside our own app. Which product is that?**

You want Claude Platform, Anthropic's offering for building Claude into your products. It takes developers from a first call through to production, using the API, Claude Console, and MCP.

Claude Code is easy to confuse with it, since both are aimed at people who write software. Claude Code is for building software with Claude: planning, writing, debugging, and shipping wherever you code. Putting Claude inside the product you ship is the job of Claude Platform. Anthropic's education team offers free learning material on Claude Platform at Claude Academy (academy.claude.com).